The native GitHub integration is a feature that Anthropic introduced with the Claude Enterprise plan on September 10, 2024. It lets engineering teams sync GitHub repositories with Claude, so they can work alongside their codebase to iterate on new features, debug issues or onboard new engineers. On announcement day it was available in beta for early Enterprise plan users, and Anthropic said it planned to make it more broadly available later that year.